**Can I share the `--web` address with my team?**

*I figured `--web` gives me a hosted link to a Claude Managed Agents session that colleagues could open.*

It isn't hosted. The `ant` CLI serves the Claude Console's session viewer from a local server on `127.0.0.1`, and that server accepts no connections from other machines. The command prints the URL and opens it in your browser. Add `--no-browser` to skip the opening step:

```bash
ant beta:sessions connect sesn_011CZkZAtmR3yMPDzynEDxu7 --web --no-browser
```

The URL can be opened once, within 2 minutes of being printed. In the viewer you can send messages, interrupt the agent, and allow or deny tool calls. The server runs until you press Ctrl+C in the terminal.